A data catalog at a furniture manufacturer lists what each company bucket holds. The developer of its assembly-instructions assistant, which uses Claude, has to write the entry for a new bucket that Anthropic will write to, and her draft says only "AI logs."

The bucket is customer-owned storage for Enterprise Frontier Safeguards (EFS, in beta), and three categories of data can go into it:

- **Sealed Safety Data:** prompts, responses, and model reasoning, encrypted in Anthropic's format.
- **Transcripts:** readable copies of a prompt and response, for her team to read.
- **Safety Correspondence:** Safety Cases, Safety Notices, and the team's Safety Case Responses. It never holds prompts and responses.

She replaces the single label with these three. EFS requires the bucket for Sealed Safety Data. For Transcripts and Safety Cases, the bucket is optional on Claude Platform and required on the AWS and Google Cloud offerings.